**Q: Does a Claude Code transcript only record the back-and-forth between me and Claude, or is there more in it?**

There can be more. A Claude Code session transcript is a plaintext file on disk, and besides your messages it can hold the material that Claude Code sends to the model along with them:

* the system prompt
* the definitions of the tools available to the model
* the parameters of the requests
* the instruction files Claude Code loaded, such as CLAUDE.md

In practice, the contents of your project's CLAUDE.md can appear inside a transcript even though you never typed or pasted them into the conversation. Keep that in mind before you hand a transcript file to someone else.